Orient is Step 1 of vendor-agreement-review, a skill in Anthropic's commercial-legal plugin. It tells Claude to read the whole agreement once, fast, and record seven things: the agreement type (MSA, SaaS subscription, professional services, license or other); the company's side (the plugin assumes customer and flags it if not); the counterparty, and whether it is a BigCo that won't negotiate or a startup that will; annual or total value if stated; term and renewal mechanics; whether a data processing agreement (DPA) is attached, referenced by URL or missing; and whether the order form is separate or integrated.